Filtering by confidence while still searching for bugs can keep real findings out of the report, and taking that filtering out of the search often helps. In a harness that verifies, deduplicates, or ranks afterward, Claude Opus 4.8 should be told plainly that its task at the finding stage is coverage. The recommended prompt, which says "a separate verification step will do that," is also usable in a harness where no second step has been built.